Ana maintains a desktop app with a command menu and a server status panel. After a user updates a plugin in the middle of a session, she wants to refresh both and show whether anything failed to load.

In the TypeScript Agent SDK, `reloadPlugins()` returns an `SDKControlReloadPluginsResponse` that describes the session after the call. Its `commands`, `agents` and `mcpServers` hold the session's commands, subagents and MCP server status, in the same shapes that `supportedCommands()`, `supportedAgents()` and `mcpServerStatus()` return. Rendering code written for those methods therefore accepts them as they are. `plugins` lists the loaded plugins, and `error_count` is the number of errors from loading plugins.

```typescript
const result = await q.reloadPlugins(); // q is the Query from query()
console.log(result.commands, result.agents, result.mcpServers);
if (result.error_count > 0) {
  console.log(`${result.error_count} plugin load errors`);
}
```